A first-year analyst has scribbled questions for a target company's executives in no particular order, jumping from hiring to margins to competitors. He needs a structure before the presentation.

The `dd-meeting-prep` skill, found in the private-equity plugin of Anthropic's anthropics/financial-services repository, organizes questions by priority and topic, and the structure depends on the type of meeting. For a management presentation it uses six topic groups:

1. Business Overview
2. Revenue & Growth
3. Competitive Positioning
4. Operations & Team
5. Financial Deep-Dive
6. Forward Look

Business Overview is marked as the warm-up, with prompts such as "Walk us through the founding story and key milestones." The analyst's hiring questions belong under Operations & Team, and his margin questions under Financial Deep-Dive. Expert network calls and customer reference calls have their own separate question sets.